**Q: I heard one engineer can now run Aura Intelligence's whole machine learning pipeline since it adopted Claude. True?**

That matches Anthropic's case study on Aura Intelligence. The workforce analytics company changed its ML pipeline from a traditional structure that required multiple specialists into a system in which a single engineer can manage the entire process. The case study reports two further effects on Aura's engineering team, which uses Claude in Amazon Bedrock. Claude eliminated the four to five engineering sprints previously required for fine-tuning, and the solution enabled automated quality assurance (QA) processes. It adds that this efficiency lets Aura serve more clients while keeping its lean startup structure.